**How can approval cover files nobody downloaded yet?**

*Something puzzles me about MCP skills. Hosts fetch files only on demand, yet a user's approval is supposed to be tied to the content. How can you approve bytes that haven't been retrieved?*

The approval isn't tied to retrieved bytes. In SEP-2640, the MCP Skills Extension proposal (created 2026-04-23, status Final), content-bound approval binds to the skill entry's `resources` set, the list of the skill's files with their URIs, digests and sizes. That is why lazy retrieval, fetching each file only when it's needed, is compatible with it. Suppose a user approves a skill and the model reads `skill://pdf-processing/references/FORMS.md` long afterward. The host fetches the file at that moment and verifies it against the approved `resources` set.